A written list of API calls can fall out of step with the live service, so a Claude Managed Agents (CMA) call may fail on a field name. The instruction for that case is to trust the live documentation: check it, adapt, and retry a single time. This rule opens `cma-api.md`, the command reference of the launch-your-agent skill in anthropics/launch-your-agent on GitHub. That file dates its material twice, a reading of platform.claude.com/docs/en/managed-agents/* on 2026-06-14 and a refresh on 2026-09-21, and it notes that the shapes the refresh added were taken from the docs without having been run yet.